**Case study: a changelog drafter planned in two milestones on Claude Managed Agents**

A small team ships a mobile app and its backend from separate GitHub repositories. They want Claude Managed Agents to draft one combined changelog, and they split the project so that the first milestone proves the basics.

**Milestone one: a single agent, end to end.** The minimal flow runs agent, environment, session, stream, in that order. The team expects to revise the agent often, which the agent operations cover: create, update, list versions and archive. Their client follows the session through its status transitions and handles idle and terminated as separate cases.

The same client reads the event stream, which has several event types. Its task list includes stream-first ordering and reconnecting with deduplication of events, and steering patterns are noted for later.

Inputs come in two ways. Each codebase is a `github_repository` resource, and multi-repo mounting covers having both of them; token rotation goes on the maintenance list. The house style guide arrives as a file, through upload, a mount path and session resources. Once the draft exists, the client lists the session's outputs and downloads it.

**Milestone two: dividing the labor.** The team would like one sub-agent to summarize the app changes and another to summarize the backend changes. Managed Agents supports multi-agent orchestration, and the design has three questions to answer: which composition pattern to use, how the sub-agents are invoked, and how their results are handed off.